Rehearsals start soon, and a theater company's developer wants the Claude API to draft call sheets. The company's Claude Team plan began this billing month with three Standard seats and two Premium seats. Since then, the stage manager has been given a third Premium seat. The developer is about to claim the plan's included API credits for the first time and expects the new seat to count.

It counts from next month. Every monthly API credit on a Team plan, the first one included, is based on the seats on the plan at the start of that billing month. At $20 USD per Standard seat and $100 USD per Premium seat, the first credit is $260 USD. The added Premium seat raises the following month's credit to $360 USD, still under the $500 USD cap on the pooled balance. The developer budgets the first month's testing against $260 USD.